**Q: I've been treating `STEER.md` in the cwc-long-running-agents setup as a home for standing instructions that Claude Code sees again and again. Have I understood it correctly?**

That is not how the file works. In Anthropic's anthropics/cwc-long-running-agents repository, the hook `.claude/hooks/steer.sh` surfaces the content of `./STEER.md` to the agent once and then clears it. Whatever you write there is delivered a single time, after which the content is gone, so it is a one-shot message and not a standing instruction. The config's ongoing conventions are in a different file, `.claude/CLAUDE.md`, which covers the progress file, working one feature at a time, and proof before passing.